`skills` is one of the read-only attributes of `anthropic_beta_agent`, the data source in the Anthropic Terraform provider that looks up a Managed Agents agent. Its type is Attributes List, and its nested schema has two variants, `anthropic` and `custom`. The paths of those nested schemas are `skills.anthropic` and `skills.custom`, and both are read-only as well.